**Q: We run subagents and agent teams in Claude Code and want to track them. What events can we hook?**

Three hook events cover that activity. `SubagentStart` fires when a subagent is spawned, and `SubagentStop` fires when a subagent finishes, so the pair brackets a subagent's run. For agent teams, `TeammateIdle` fires when a teammate is about to go idle, which is just ahead of the idle state rather than after it.

For each event, Claude Code passes JSON context to your handler: command hooks read it from stdin, and HTTP hooks get it as the POST request body. A subagent finishing is reported by `SubagentStop`, while `Stop` is the event for Claude finishing its response.